A member who already had a per-user spend limit before an automatic raise gets that earlier figure back once Anthropic reverts the raise. The Claude API's beta List Effective Spend Limits method, which Claude Enterprise organizations call at `GET /v1/organizations/spend_limits/effective`, reports the figure to be restored as a quoted string next to a type tag:

```json
{"amount": "50000", "type": "amount"}
```

This object is the `BetaSpendLimitAutoRaiseRevertsToAmount` variant, and it appears in a row under `auto_raise.reverts_to`.